The head of design at a mid-sized company keeps receiving decks with the wrong typefaces and palettes. Before recommending a fix to colleagues, he wants to see which tools a Claude plugin actually exposes for that kind of cleanup.

The auxi plugin, listed in the Claude marketplace, lets Claude check an open PowerPoint deck against brand guidelines and fix off-brand fonts and colors through the auxi add-in. Its tool list includes these seven:

- `brand_check`
- `checker_scan`
- `checker_fix`
- `change_fonts`
- `edit_colors`
- `get_presentation_colors`
- `get_theme_info`

Colleagues who want Claude to use them need an active auxi license and Microsoft PowerPoint with the auxi add-in installed, running and signed in, with a presentation open.